# Design note: moving Claude Code sandbox settings from macOS to Linux or WSL2

A developer's Claude Code settings on a Mac contain this block, which lets sandboxed commands use one Unix socket and run a local server:

```json
{
  "sandbox": {
    "network": {
      "allowUnixSockets": ["~/.ssh-agent.sock"],
      "allowLocalBinding": true
    }
  }
}
```

Neither key carries over to Linux or WSL2.

**The socket list is ignored.** On those platforms a seccomp filter blocks `socket(AF_UNIX, ...)` calls. The filter can't inspect socket paths, so Claude Code disregards `allowUnixSockets`. The key that permits Unix sockets there is `allowAllUnixSockets`:

```json
{
  "sandbox": {
    "network": {
      "allowAllUnixSockets": true
    }
  }
}
```

This is much wider than a one-path list. It opens:

- every Unix socket, including the Docker socket, which can give control of the host;
- VM sockets in the `AF_VSOCK` address family, on both Linux and WSL2;
- on WSL2, the interop socket that launches Windows binaries such as `cmd.exe` and `powershell.exe`.

Leaving the key at its default, `false`, keeps the seccomp block on Unix-socket connections in place.

**Local binding does nothing.** On macOS, `allowLocalBinding` matters because its default of `false` stops sandboxed commands from listening on a port or connecting directly to servers on localhost. On Linux and WSL2 the key has no effect at either value, since each sandboxed command gets a loopback interface of its own.